**Design note: exempt or inspect the MCP tunnel client**

When a forward proxy intercepts TLS in front of a Claude Enterprise MCP tunnel stack, you choose what it inspects. There are two options, and they differ in how they treat the tunnel client (`tunnel-client`), the component that holds long-lived connections to Anthropic.

**Option A: exempt the tunnel client.** Exclude `elm.relay.anthropic.com` and `maple.relay.anthropic.com` from interception. Scope the exemption to the tunnel stack's egress addresses alone. Other machines then remain covered by inspection and by Tenant Restrictions, the network-level access control for Claude.

**Option B: inspect all connections.** This gives the forward proxy considerable reach. It can read both tokens, the connect token and the setup token, and it can send requests of its own to your MCP servers. It must also handle the tunnel client's WebSocket connection, which all calls share. For the two relay hostnames, it has to permit the WebSocket upgrade over HTTP/1.1, leave the `Authorization` and `X-Relay-*` headers unchanged, accept binary messages of up to 128 KiB, and forward every binary message, ping, and pong without added delay.

**Settings that hold under either option.**

- The `anthropic-beta` header passes unchanged in requests from the setup component (`setup`) to `api.anthropic.com`.
- The `Authorization` header stays out of the forward proxy's logs.
- With Tenant Restrictions in use, `api.anthropic.com` remains under interception, and the organization that owns the tunnel is on the Tenant Restrictions list.